**Q: My Claude Code mod adds a namespace in `engine.create`. When another mod calls my method, a relative path lands somewhere I didn't expect. Whose context am I running in?**

The caller's, for a while. When another mod's hook calls a method on a namespace you added to the mods API in `engine.create`, the `$` calls inside your method run in that hook's context. This lasts until every hook on that event has returned.

Two examples show the effect. A relative path resolves against the calling hook's working directory, which explains what you saw. And `$.prompt.submit` rejects while the turn is waiting on that hook.

Once all hooks on the event have returned, any further calls your method makes run in your own mod's context.